Without changing anything for live users, the owner of a library book-recommendation assistant wants to learn whether the app rewrites old turns. On the Claude API, adding the beta header `thinking-binding-controls-2026-08-01` while leaving `thinking.block_binding.prefix_mismatch_behavior` unset does this: the header alone does not turn enforcement on or change what the model receives.

Preserved thinking ties each `thinking` block to the conversation before it. When a block fails that prefix check on a request that gets no error, which is possible on Claude Fable 5.1 for example, `input_transformations` lists it:

```json
{"type": "thinking_mismatch_allowed", "path": "messages.5.content.0", "reason": "prefix_binding_mismatch"}
```

The reason for this type is always `prefix_binding_mismatch`. The block reached the model unchanged and was billed. Every thinking block after the edit gets its own entry, so a single edit can produce a long list.